One animation studio is buying substantially all the assets of another, and among them is a modified build of FFmpeg 7.0.2. The buyer's lawyer wants to know which rights arrive with the copy.

The GNU General Public License v3.0, reproduced for FFmpeg 7.0.2 in THIRD_PARTY_NOTICES.md of anthropics/skills, calls such a deal an "entity transaction." Section 10 defines it as a transaction transferring control of an organization or substantially all assets of one, subdividing an organization, or merging organizations.

If propagation of a covered work results from the deal, each party that receives a copy also receives whatever licenses to the work its predecessor in interest had or could give under the automatic licensing rule. It also gains a right to possession of the Corresponding Source, the work's source code, from the predecessor, provided the predecessor has it or can get it with reasonable efforts.